**I assumed Amazon Bedrock's Messages API supports the `compaction` parameter on every model the Claude API does. True?**

No, the list is shorter. On-demand compaction (beta `compact-2026-09-04`), where your application requests a conversation summary with the `compaction` parameter, is in beta on Amazon Bedrock's Messages API for eleven models:

- Claude Fable 5.1 and Fable 5
- Claude Mythos 5.1 and Mythos 5
- Claude Opus 5.5, Opus 5, Opus 4.8, and Opus 4.7
- Claude Sonnet 5.5 and Sonnet 5
- Claude Haiku 5.5

Claude Fable 5.2, Mythos 5.2, Mythos Preview, Opus 5.6, Opus 4.6, Sonnet 5.6, and Sonnet 4.6 support the feature on the Claude API but aren't listed here. Amazon Bedrock's `bedrock-runtime` has a separate list.